LLM is the abbreviation for large language model: an AI language model that has many parameters and was trained on vast amounts of text data. Such a model can carry out a variety of useful tasks, among them generating human-like text, answering questions and summarizing information. Anthropic built Claude on an LLM that has been fine-tuned and also trained using RLHF, which stands for reinforcement learning from human feedback.